Leave the old release's files unedited and keep the old release running: that is the default for an operator whose self-hosted Claude Managed Agents setup needs more than the standard upgrade. Settings changes belong in the new release's files alone. These extra tasks are the upgrade special cases, and the default timing and file rule hold for each one unless that case states something different.